**Code review: a validation list for Claude Code telemetry attributes**

A teammate proposes this list of accepted values for a pipeline that checks Claude Code's OpenTelemetry events:

```json
{
  "hook_source": ["policySettings", "merged"],
  "hook_type": ["command", "prompt", "http"],
  "mention_type": ["file", "directory", "agent", "mcp_resource"],
  "required_on_all_hook_events": ["hook_definitions", "hook_matcher"]
}
```

**`hook_source` differs by event.** The two values shown are right for `claude_code.hook_execution_start` and `claude_code.hook_execution_complete`. On `claude_code.hook_registered`, the attribute is `"userSettings"`, `"projectSettings"`, `"localSettings"`, `"flagSettings"`, `"policySettings"`, or `"pluginHook"`, so that event needs its own list.

**`hook_type` is short by two.** The registered event can also report `"mcp_tool"` and `"agent"`.

**`mention_type` lacks `"peer"`.** `claude_code.at_mention` uses it when a user mentions one of their other Claude Code sessions, on v2.1.232 or later. Please also check `success`, which is `"true"` or `"false"` depending on whether the mention resolved.

**Neither required field is unconditional.** `hook_definitions`, the JSON-serialized hook configuration, appears on the two execution events only when detailed beta tracing and `OTEL_LOG_TOOL_DETAILS=1` are both enabled. `hook_matcher` belongs to the registered event and needs `OTEL_LOG_TOOL_DETAILS=1` as well as a matcher that is set.

**Better candidates exist.** All three hook events carry `hook_event`, for example `"PreToolUse"` or `"PostToolUse"`. Both execution events also include `hook_name`, the full name with its matcher, such as `"PreToolUse:Write"`; `num_hooks`, the number of matching hook commands; and `managed_only`, which is `"true"` when only managed-policy hooks are permitted.